**Comparing the attributes of a vault in `anthropic_beta_vaults`**

In the Anthropic Terraform provider, a public beta release installed from `anthropics/anthropic`, the `anthropic_beta_vaults` data source lists vaults in its `items` attribute. Every entry in that list carries the same six attributes, and all of them are read-only. They fall into two groups of three.

The first group identifies and describes the vault:

| Attribute | Type | Contents |
|---|---|---|
| `id` | String | The vault's unique ID, of the form `vlt_...` |
| `display_name` | String | A human-readable name for the vault |
| `metadata` | Map of String | Arbitrary key-value metadata attached to the vault |

`id` and `display_name` are both strings, but they serve different readers: `id` is the unique identifier, while `display_name` is the name meant for people. `metadata` is the only one of the six that is not a plain string.

The second group records time:

| Attribute | Type | Contents |
|---|---|---|
| `created_at` | String | A timestamp in RFC 3339 format |
| `updated_at` | String | A timestamp in RFC 3339 format |
| `archived_at` | String | When the vault was archived; null if not archived |

`archived_at` differs from the other two in that its value depends on the vault's state. A vault that has not been archived has null there, so the attribute also tells a configuration whether a given vault is archived.